Five confirmations, a round of quick probes and a fast decision tree make up the preflight sequence for a Zoom Contact Center integration on Android. The order is:

1. Confirm the integration surface.
2. Confirm required credentials.
3. Confirm lifecycle order.
4. Confirm event/state handling.
5. Confirm cleanup and upgrade posture.
6. Run quick probes.
7. Apply the fast decision tree.

This sequence is intended for use before deep debugging, and it comes from the Contact Center Android 5-Minute Preflight Runbook in the Zoom plugin for Claude.